**Matching reasoning depth to five jobs at a ski resort**

A ski resort runs Claude behind lift-status replies, rental questions, staff rostering, season planning and a one-off expansion study. Using identical settings everywhere leaves some jobs sluggish and others thin.

With adaptive thinking on the Claude API, Claude decides per request whether to think, and the effort level sets how readily and deeply. From least thinking to most:

- `low` thinks as little as possible and skips it where speed matters most (lift status).
- `medium` thinks moderately and can skip routine questions (rentals).
- `high` thinks on most requests that gain from it, deeply on complex ones (rostering).
- `xhigh` goes more readily and deeply than `high`, for long exploration (season planning).
- `max` thinks the most readily and deeply, limited in length only by `max_tokens` (expansion study).

A thinking block is not guaranteed at any level, so each integration must cope without one.